"Check which workspace you're in before you apply!" reads the comment at the top of a board-game café chain's Terraform folder. The reminder exists because one Claude organization holds both the experiments workspace and the one behind the live reservations bot.

The Anthropic Terraform provider can enforce what the comment only asks for. On the Claude API, the provider block accepts an optional `workspace_id` next to the required `organization_id`, and the provider then checks the workspace as well as the organization:

```hcl
provider "anthropic" {
  organization_id = "00000000-0000-0000-0000-000000000000"
  workspace_id    = "wrkspc_00000000000000000000000"
}
```

The team copies the live workspace's ID from Workspaces in the Claude Console (https://platform.claude.com/settings/workspaces). A credential that acts in some other workspace now makes the provider stop with an error. Organization-level credentials such as an Admin API key are different: a block that uses one can't set `workspace_id`.